"Can we keep one model list for all our clouds?" asks an engineer whose product has Claude operate a desktop radio-scheduling program. His customers reach Claude in four ways.

The computer use tool gives Claude screenshots, mouse and keyboard. Its Messages API support is identical on the Claude API, Claude Models on Google Cloud (Anthropic managed), Claude Models on Google Cloud (Google managed) and Microsoft Foundry (hosted on Anthropic), so one list covers those four.

- **Available:** Claude Fable 5.2, Mythos 5.2, Fable 5.1, Mythos 5.1, Fable 5, Mythos 5, Opus 5.6, Opus 5.5, Opus 5, Opus 4.8, Sonnet 5.6, Sonnet 5.5, Sonnet 5 and Haiku 5.5.
- **Beta:** Claude Opus 4.7, Opus 4.6, Opus 4.5, Sonnet 4.6 and Haiku 4.5.

The beta models require a beta header. Amazon Bedrock, Amazon Bedrock (bedrock-runtime), Claude Platform on AWS and Microsoft Foundry (hosted on Azure) each have their own list.